An applied settings change that only lists domains or caps page tokens is enough to give agents web access on a self-hosted Claude Managed Agents server. Session text can then flow out through queries to the search service and through URLs to fetched sites. The three limits with this side effect are `web_tools.max_content_tokens`, `web_tools.allowed_domains` and `web_tools.blocked_domains`. The same result comes from the direct switch in the YAML settings file, which likewise needs applying:

```yaml
web_tools:
  enabled: true
```